**"Add an example to match" and "Ask for options" in Claude Cowork**

Two practices improve drafts in Claude Cowork. "Add an example to match" means dropping an example the user likes into the working folder, the local folder Cowork reads from, so that Cowork matches its structure and voice. "Ask for options" means adding "draft three versions with different angles" to the prompt and then picking the version that works best.